**Q: I'm getting `grant_required` when I register our S3 bucket as External Storage. I assume our bucket policy is missing a grant, so which permission should I add?**

The code isn't about your bucket policy. The Claude API's beta Create External Storage endpoint (`POST /v1/organizations/external_storage`) sends `grant_required` with HTTP 400 when Anthropic hasn't approved External Storage for you. External Storage is a bucket in your own cloud account that Anthropic writes inference data to from each Workspace it is attached to. The missing approval can be for the organization, for the Workspace, or, when the storage is bound to a user profile through `user_profile_id`, for that user profile. The way to resolve it is to contact your Anthropic account team.